**Q: I read a lot of arXiv papers. I assume that with the PDF Viewer plugin I need to hunt down the PDF link each time, since the abstract page isn't a PDF?**

That step is unnecessary for arXiv. With the `/pdf-viewer:open` command of the PDF Viewer plugin, found in Anthropic's anthropics/knowledge-work-plugins repository, an abstract link of the form `arxiv.org/abs/...` is converted to the PDF URL automatically. You can hand the command the abstract link as it is.

Your assumption does match the command's general guidance for web addresses: it accepts any direct HTTPS PDF URL and asks for the PDF link rather than a landing page. arXiv is listed separately as a supported source, with the automatic conversion noted.